A clinic student who receives a structure and a checklist rather than finished text, and who is asked to write each section personally, is working in a mode where Claude acts as a reviewer. The instructions call for feedback on register, reading level, required elements and anything left out, and Claude may offer to fill a section only after the student has tried once. This mode is the `guide` posture, the default value of `pedagogy_posture` in the legal-clinic plugin's draft skill in Anthropic's claude-for-legal repository.